Where do the results go when an MCP tunnel on Claude Platform (research preview) is initialized or its server certificate is renewed? The choices are a directory, written as `dir:/path`, or a Kubernetes secret, written as `k8s-secret:NAME`. Only a run inside a Kubernetes pod may leave the destination unstated. Everywhere else, `setup init` and `setup renew-cert` need it spelled out in `--output`.

```bash
docker compose run --rm setup init \
  --api-url <claude-api-base-url> \
  --output dir:/path
```